To let just certain custom tools supply fetchable URLs to `web_fetch`, a Managed Agents agent on Amazon Bedrock names them in a list of up to 128 distinct entries, with a minimum of one. Allowing no custom tool at all is written differently, because an empty list is rejected and "none" covers that case, as shown below. The Anthropic Terraform provider calls this list `only.tools`, under `web_fetch.url_sources.client_tool_results` in the `anthropic_beta_bedrock_agent` resource.

```terraform
client_tool_results = { none = {} }
```